# Worked example: predicting what `claude_user_settings_updated` will show

In the Compliance API feed (`GET /v1/compliance/activities`), the type `claude_user_settings_updated` records a user updating their personal settings. Suppose one user makes four changes in an afternoon. Which ones will the feed record, and with what detail?

**The rule.** Recording is limited to a fixed set. The Claude Code entries are `claude_code_pr_steward_enabled`, `claude_code_pr_steward_instructions` and `claude_code_workflows_enabled`. The rest are `account_advisor_memory_enabled`, `analysis_tool_enabled`, `artifacts_enabled`, `cli_op_permissions_enabled`, `conversation_preferences`, `cowork_global_instructions`, `enabled_saffron`, `google_calendar_integration_enabled`, `mcp_tools_enabled`, `past_chat_search_enabled` and `web_search_enabled`. Events from earlier periods may mention settings beyond these.

**Change 1: web search is turned off.** `web_search_enabled` belongs to the set, so the change is recorded.

**Change 2: the display name is edited.** `display_name` is outside the set, so no new record results. It may still turn up in older events.

**Change 3: memory is turned off, saved for one organization.** Memory appears under the identifier `enabled_saffron`, and it is recorded only when saved for one organization. That condition holds here, so the change is recorded. `past_chat_search_enabled` is subject to the same condition.

**Change 4: an MCP tool is toggled.** `mcp_tools_enabled` is in the set, so the change is recorded, but its values may not be. If the activity's `organization_id` is null, `previous_value` and `current_value` are always null. If `organization_id` is set, they can still be null or absent.

**Result.** Changes 1, 3 and 4 are recorded and change 2 is not. For change 4, a null value should be read as "value not returned", not as "tools turned off".